**Q: New to this space. Has Factory published any benchmark results for its coding agent, and does that agent run entirely on Claude?**

Factory published a technical report, cited in Anthropic's case study on the company, in which its Code Droid delivered state-of-the-art performance on software engineering benchmarks. The Code Droid is Factory's agent that takes a ticket from a system such as Jira or Linear and produces a pull request implementing the feature or fix. On your second question, the case study describes the Code Droid as "powered in part by Claude," so Claude is one part of what powers it. The performance claim comes from Factory's own report, and the case study does not name the specific benchmarks or give scores.